Whether retrying could bring back a missing attestation comment depends on the cause that the Security posture schema of the Compliance API reports. A key created outside the organization, such as a parent-organization key (`requires_organization_key`), gains nothing from retries. A failed read (`unavailable`, also the reading for any newly added value) might clear, unless the customer must act. Lacking both `read:compliance_user_data` and `read:org_audit` (`not_permitted`) also nulls `attested_by`. `not_enabled` means no comments for that organization, while `available` means no comment or one just saved. The field is `comments_status`, and the endpoint sends only `not_enabled` or `not_permitted`.